An organization's compliance settings sit at /v1/organizations/compliance_settings, a path with no ID in it. A GET reads them and a POST changes them, and in either case the result is an `OrganizationComplianceSettings` object. The Anthropic Python SDK wraps the read as the argument-free `retrieve()` and the change as `update(**params)`, both found on `client.organization.compliance_settings`.

```python
# client is the SDK client; params holds keyword parameters
compliance = client.organization.compliance_settings
current = compliance.retrieve()        # GET
changed = compliance.update(**params)  # POST
```